Last spring Jonas archived the Claude project for his accounting integration. Now a client wants changes, the project isn't in his sidebar, and he's about to set up a new one.

He can bring the old one back. A project, part of the Projects public beta on Pro, Max, Ultra, Team and Enterprise plans, is an ongoing conversation where Claude starts a thread for each task. Archiving hid it from the sidebar and archived its cloud threads, the ones that run as cloud sessions, stopping any that were running or watching a pull request.

Restoring takes three steps. Jonas opens the project from the Projects page and clicks **Unarchive**. Then he tells Claude in the project conversation which work to pick up, for example, "Continue the invoice export work." This works for archived projects only, since deleting a project can't be undone.